A used bookstore's importer assumes that every item from a finished bulk Claude job holds a shelf blurb in its first content block. The developer wants collection code that rests on neither assumption.

Results from the Message Batches API come in four types: `"succeeded"`, `"errored"`, `"canceled"` and `"expired"`. A Python pattern for gathering outputs reads the message only for the first type, then searches the content for a text block:

```python
results = {}
for result in client.messages.batches.results(batch.id):
    if result.result.type == "succeeded":
        msg = result.result.message
        results[result.custom_id] = next((b.text for b in msg.content if b.type == "text"), "")
```

Here `client` is an `anthropic.Anthropic()` instance and `batch` is a batch whose `processing_status` is `"ended"`. The `next(...)` expression picks the first block whose type is `"text"` and falls back to an empty string when none exists. Each blurb is stored under the `custom_id` that the bookstore assigned to its request.